Setting `bootstrapEnabled` to `false` makes Claude Desktop use the device profile in place of server-delivered configuration during a bootstrap outage, but two kinds of Enterprise Admin Console organizations should wait for the outage to end instead. Those using the console under HIPAA should wait because the workaround turns off the app's HIPAA restrictions. Those relying on the hooks, restrictions, and other Claude Code settings in the console's JSON should wait because those settings don't apply in Claude Desktop while the key is `false`, even if the JSON is copied into the profile.